Members of an organization with HIPAA compliance enabled may want to run research code on their own computers or over SSH. An Owner is the one who can allow this, as an addition to setting up Claude Science (beta) for the organization. The organization uses Claude Science at its own risk, because the feature falls outside its Business Associate Agreement and must not receive protected health information.